**Q: IT says Claude Code is set up for Claude for Government on my laptop. What do I actually do to log in?**

Run `claude` in a terminal, or enter `/login` at the Claude Code prompt if you have used Claude Code on this device before. The **Cloud gateway** screen shows your agency's gateway address, and you press **Enter** to connect.

On your first connection from the device, you confirm the gateway's certificate fingerprint. Claude Code then opens the Claude for Government sign-in page in your default browser and displays a one-time code in the terminal. Sign in with your agency's identity provider, check that the code on the page matches the one in the terminal, and approve.

This flow needs the managed settings already on the device. Claude Code is in early access in Claude for Government.